A fitness app company adopted Claude's private-server link early, and after a breach its developer intends to copy the old configuration forward and change a few lines. The old tunnel's page carried the banner "This is a beta tunnel."

That banner rules out reuse. When a compromised MCP tunnel in Claude Enterprise showed it, the replacement tunnel is set up with new files, for a different reason on each deployment method:

- **Helm:** begin from a new `values.yaml`. Chart 3 refuses the values and images of chart 2, the research preview's chart.
- **Docker Compose:** use a new directory. The old `.env` can hold the old token or key.

The developer then follows the Helm or Docker Compose setup with new tokens and a new certificate authority (CA), and the connectors are added again.